**`$CLAUDE_PLUGIN_OPTION_<KEY>` in Claude Code plugin hooks**

`$CLAUDE_PLUGIN_OPTION_<KEY>` is the environment variable through which a shell-form Claude Code plugin hook, a command hook with no `args`, reads a plugin option value. For an option named `webhook_url`, the variable is `$CLAUDE_PLUGIN_OPTION_WEBHOOK_URL`. It is needed because a shell-form `command` that references `${user_config.*}` fails with an error. The alternative is to set `args`, which switches the hook to exec form, where `${user_config.*}` values are substituted.